Suppose a user asks what to pack for a walk and Claude calls a weather tool before replying. The application's code now has work to do: it takes the response containing the call and builds another request out of it. Two requests therefore stand behind the one answer the user sees. This follows from how the Claude Messages API works, since each request supplies a conversation and each response is Claude's next message in it.